Carlos sees a 403 whenever a Claude session calls his warehouse's older internal service, and the service's own logs show no request arriving. The address he gave starts with `http://`.

His sessions go through Claude Code's self-hosted Agent Proxy, which adds saved credentials to outgoing requests over TLS only. When a request would carry a saved credential over plain HTTP, the proxy refuses it with HTTP 403 and sends nothing to the host, which accounts for the empty logs. Calling the service at an `https://` address satisfies this rule.

The service listens on an unusual port, so Carlos also checks whether that needs listing. It doesn't: `allowed_hosts`, the list in the proxy's secrets file that decides which hosts may receive an entry's secret, doesn't limit the port.